During a design review, an operations engineer named Hana proposes that her team's MCP server number each payroll run itself and send the number back in its reply. A colleague asks what happens if the reply never arrives.

That objection is why the Model Context Protocol proposal SEP-1686 (Tasks, created 2025-10-20) rejected server-generated task IDs. A task ID is the identifier used to query a task's state and results. If the server assigns it, a timeout or connection failure leaves the client not knowing whether the task was created, and the client has no safe way to retry without potentially creating duplicate tasks. The proposal had the client generate the ID instead, so a retry carries the same ID and the server answers a duplicate with an error.

SEP-1686 is a historical record of the experimental `2025-11-25` tasks feature; the current specification is the authority.